**Setting up the harness for a long Claude API latency search. Should concurrency be a per-stage knob?**

Make it a single setting. Total concurrency is settled along with the decision rules, before the first comparison, and it stays fixed for the whole measured latency search (the staged weighing of many speed changes on an eval). There is one exception, which applies when concurrency or items per request is itself the lever, meaning the change under test. For those levers the measurement is different: time the whole job, and run it at production's concurrency. All the other comparisons keep the total you fixed at the start.